**Q: We never send a `thinking` field, so output billing should look the same after swapping `claude-opus-4-8` for `claude-fable-5-2`, correct?**

That assumption breaks, because the default flips. Claude Opus 4.8 only thinks when a request asks it to. Claude Fable 5.2 treats a Messages API request without `thinking` as a request for adaptive thinking, where the model decides when and how much to reason.

Those thinking tokens are charged as output tokens. They also share the `max_tokens` limit with the visible reply, so a ceiling sized for answer text alone needs a second look. You can't switch thinking off: `thinking: {type: "disabled"}` returns a 400 error on Claude Fable 5.2. For workloads that need less reasoning, lower the `effort` parameter, which controls how deeply the model thinks and defaults to `high`.